The discovery phase is what happens to plugins when Claude Code starts, as described in `component-patterns.md`, a reference in the plugin-dev plugin's plugin-structure skill. It has five steps. First, Claude Code scans enabled plugins, reading `.claude-plugin/plugin.json` for each. Second, it discovers components in default and custom paths. Third, it parses definitions by reading YAML frontmatter and configurations. Fourth, it registers the components so they become available. Fifth, it initializes by starting MCP servers and registering hooks.